Whether an official Model Context Protocol (MCP) extension was settled or still being reworked was something implementers once had no way to determine. Labels varied and had no definition: `ext-skills` published `specification/stable/`, `ext-tasks` called schema snapshots "Stable" or "Development", and `ext-auth` had both `specification/stable/` and `specification/draft/`. SEP-2133 also let maintainers alter official extensions whenever they liked, with no review by the Core Maintainers. This missing stability signal was one motivation for SEP-3392, "Extension Lifecycle", created on 2026-09-25.